The safeguards on Claude Fable 5, Fable 5.1, and Fable 5.2 are intentionally broad, so a user may find that legitimate work in a covered area is blocked repeatedly, or that a request with no apparent link to any safeguard category was stopped. Anthropic asks to hear about both cases, because reports of wrongly blocked requests help it make the safeguards narrower and better. The option for filing such a report is "Send feedback".